**Which single sign-on form to use before Claude Desktop 2.7032.0 is everywhere**

While any device in your fleet runs a Claude Desktop version earlier than 2.7032.0, keep gateway single sign-on configured as `inferenceCredentialKind: "interactive"` with `inferenceGatewayOidc`. That form continues to work. Once all devices are at 2.7032.0 or later, you can write the equivalent using the keys shared with Amazon Bedrock identity provider sign-in: `inferenceIdpOidc` and `inferenceIdpAuthFlow`. They go with the credential kind labeled **Identity provider sign-in (OIDC)**, whose value is `external-idp`.